`betaAutoResumeMiddleware` is a middleware in the Anthropic TypeScript SDK whose job is to resume a turn that stops early. It was added in version 1.25.0, dated 2026-12-22. That version also brought a related feature to the SDK's threads, which gained the ability to resume a turn from its token.